Amara coordinates webinars for a trade association. She wants her system told when a Zoom session begins and ends, when attendees come and go, and when the recording is ready, and she asks whether a faster channel would give her different information.

According to the guide on meeting events in the partner-built Zoom plugin for Claude, everything on her list is a meeting lifecycle event, and Zoom webhooks deliver all of them: started, ended, participant_joined/left and recording_completed.

The faster channel is Zoom WebSockets, and it carries the same events as webhooks, only with lower latency. The guide rates WebSockets low latency against medium for webhooks, at the cost of medium rather than low setup complexity. Amara's decision is therefore about speed and setup effort, not content, because either route tells her the same things about her webinars.